**We send Claude dense engineering drawings through the Claude API. Is there a tested trick for getting it to look closer at one area?**

There is: let Claude zoom. Give it a crop tool, meaning a tool it can call to pull out one region of the image and examine it, or provide the same ability through an agent skill. In testing, image evaluation scores rose consistently when Claude could "zoom" in on the regions relevant to the question. The technique adds to the improved vision that Claude Opus 4.5 and Claude Opus 4.6 already have over previous Claude models. You don't have to design the tool from scratch, because Anthropic's cookbook includes a crop tool recipe at https://platform.claude.com/cookbook/multimodal-crop-tool.